**Q: My team keeps hitting "works on my machine" problems. If we put Claude Code in a container, does it run commands on my laptop or in the container? And where do its file changes end up?**

Commands run in the container. A development container, usually called a dev container, lets you define one identical, isolated environment that every engineer on your team can run. Once Claude Code is installed in it, the commands Claude runs execute inside that container and not on the host machine.

File edits reach you as usual: changes to your project files appear in your local repository while you work. The container offers substantial protection but isn't immune to every attack, so use this setup only with repositories you trust and monitor what Claude does.